**How many people an artifact folder move added or dropped**

Moving an artifact folder changes which folders contain it, directly or indirectly, and so changes whose individual shares surround it. The Claude Compliance API (`GET /v1/compliance/activities`) reports this on the `claude_artifact_folder_moved` activity. People individually shared on a containing folder only after the move are totaled in `member_gained_count`, and those shared only before it in `member_lost_count`; undeterminable counts are absent. A zero can hide changes, because access that comes only through a group or organization-wide sharing is excluded. Counted people may also hold access by another route, for example the moved folder's own sharing.